**Which Claude product is meant for which team at an investment firm? We have coders, analysts, ops people and a small group building agents.**

Anthropic's guide "The AI investment firm" answers this in Chapter 16, "The Claude stack on the buy side." It assigns Claude Code to everyone who writes code. Investment and operations staff get the Claude app and Claude for Microsoft 365. Research works in Claude Enterprise with financial-data connectors. The group building the firm's own agents uses the Claude Agent SDK, where SDK stands for software development kit. The guide's premise is that different teams or groups within one firm work with different Claude products.